Before debugging an event handler that prints no thinking text from a Claude API stream, check the model and the request. If the model is Opus 4.7 or later, Sonnet 5 or later, Fable 5, 5.1 or 5.2, or Mythos 5, 5.1 or 5.2, empty thinking text can come from a default rather than a bug: the thinking display is omitted unless the request opts in. The opt-in for summarized thinking text is the `display` field of the `thinking` parameter, set to `"summarized"`.

```python
# Anthropic Python SDK: value for the thinking argument
thinking = {"type": "adaptive", "display": "summarized"}
```